**Design note: a browser front end for remote agent sessions**

This note records choices for a web client that uses the Browser SDK of the Claude Agent SDK for TypeScript to drive a remote CLI.

**Transport.** `BrowserQueryOptions` offers `websocket`, and version 0.3.169 added an `sse` option (type `SSEOptions`) as an alternative for consumers who prefer Server-Sent Events. The client uses `sse`.

**Follow-up suggestions.** These are opt-in. The `promptSuggestions` option, added to the Browser SDK's `query()` in 0.3.193, opts the remote CLI into emitting them.

**Recovery.** After a gap in the transport, a user could be left without a permission or dialog prompt that was still pending. `Query.reinitialize()`, introduced in 0.3.195, re-sends the initialize control request and redelivers those prompts.

**Tool labels.** Raw wire names are hard to read in a transcript. Version 0.3.179 added a `tool_use_meta` sidecar (extra metadata carried beside the content) to assistant messages, holding display-friendly names for tool calls. Version 0.3.181 added `tool_use_meta.icon_url`, filled from MCP server directory metadata. The sidecar is optional, so the client shows the wire name when it is absent.

**Going back.** A rewind control maps to the `rewind_conversation` control request from 0.3.186, which returns a conversation to a previous point and supports durable resume anchors.

**Cost panel: deferred.** Version 0.3.169 added `usage_EXPERIMENTAL_MAY_CHANGE_DO_NOT_RELY_ON_THIS_API_YET()` on `Query`, which returns structured session cost, plan rate-limit and local usage-behaviors data. The method is experimental and its name warns against relying on it, so no required feature of the client depends on it.